Only the vault's bare name appears in the handover note left for the developer of a wind-farm inspection log tool, next to two different tenant IDs. He needs to point Claude Platform at the company's encryption key in Azure Key Vault and isn't sure what to enter.

The Admin API adds such a key as an external key for customer-managed encryption keys (CMEK). Its `vault_uri` field takes the vault URI, in the form `https://<your-vault-name>.vault.azure.net/`, so the name from the note goes into that pattern. The `tenant_id` field takes the tenant ID of the vault itself, which settles which of the two to use. The key's name goes in `key_name`. In Python, with an `org:admin` access token:

```python
import anthropic

client = anthropic.Anthropic()

external_key = client.organization.external_keys.create(
    display_name="<friendly-name>",
    geo="us",
    provider_config={
        "type": "azure",
        "vault_uri": "https://<your-vault-name>.vault.azure.net/",
        "key_name": "<your-key-name>",
        "tenant_id": "<your-tenant-id>",
    },
)
```